Claude for Teams is a self-service plan that gives members access to Claude Code, and it is best for smaller teams. The plan includes collaboration features, admin tools, single sign-on (SSO), and billing management. It also includes server-managed settings, which let the organization apply Claude Code configuration organization-wide.